Diego manages a vineyard and wants his coding assistant to send a long harvest summary, a chart and a PDF to the chat on his phone. He wonders how they will arrive.

The Telegram plugin for Claude Code gives Claude a `reply` tool for sending to a chat. It takes `chat_id` and `text`. Two parameters are optional: `reply_to`, a message ID used for native threading, and `files`, absolute paths of attachments. The tool returns the ID or IDs of the messages it sent.

Long text is chunked automatically, and files go out as separate messages after the text. Images in `.jpg`, `.png`, `.gif` or `.webp` format send as photos with an inline preview, so a `.png` chart shows in the chat. Other types, such as Diego's PDF, send as documents. Each file can be at most 50MB.